The lowest piece price in a stack of finishing quotes comes from a shop that the plant has not confirmed as approved, and one invited supplier has not answered yet. A purchasing manager wonders whether the cheap quote should simply win. In Claude for Manufacturing, the supplier-quote-request skill has a bid recommendation weigh six things: price at each quantity break, first-order total (unit price times quantity, plus one-time tooling), lead time against the buyer's first article date, clause exceptions, approval status and single-source exposure. A supplier marked `not_confirmed_approved` may be recommended only with its requalification named as a condition, so the cheap shop can appear as the recommendation only on those terms. When the comparison is missing a supplier, the skill tells Claude to say so beside the recommendation, where the manager will read it.